**Decision guide: choosing a slash command pattern by its input and workload**

The plugin-dev plugin in Anthropic's claude-plugins-official repository has a command-development skill that lists seven key patterns for Claude Code slash commands. They are read-only analysis, git operations, single argument, multiple arguments, fast execution, file comparison and context gathering. This guide covers the four that depend on what the user passes in or how simple the job is. In the templates, `$1`, `$2` and `$3` are positional arguments, `argument-hint` is the frontmatter field that documents them, and @ marks a file reference.

**Does the command act on one target?** Use the single argument pattern, which the skill assigns to file operations and targeted actions.

```markdown
---
argument-hint: [target]
---

Process $1...
```

**Does it need several separate values?** The multiple arguments pattern declares `argument-hint: [source] [target] [options]` and writes `Process $1 to $2 with $3...` in the body. Workflows, deployments and comparisons are its listed uses.

**Are two of those values files to set side by side?** The file comparison pattern puts @ in front of each positional argument and serves diff analysis and migration planning.

```markdown
Compare @$1 with @$2...
```

**Is the task simple and repetitive?** The fast execution pattern is meant for such commands, and it consists of one frontmatter setting.

```markdown
---
model: haiku
---

Quick simple task...
```